A router or fallback may pick the next Claude model without asking your code, and a deliberate switch can lead to the same place: a model that doesn't accept system messages. In all other switches, the system prompt, tools and earlier messages stay the same so that returned thinking blocks keep passing the prefix check, which tests the content ahead of them. Reaching a model that takes no system messages is the one exception preserved thinking makes to that rule.